An onboarding specialist at a third-party logistics firm keeps a checklist for each new trucking partner: who the company is, how safe it is, who insures it, and whether it is authorized to operate. She wants to know how much of that list she could fill in from a Claude conversation.

The FlitIQ MCP plugin, listed in the Claude marketplace as FlitIQ — FMCSA Carrier Intelligence, gives Claude data in these areas:

- carrier identity
- CSA BASIC scores
- real insurance carrier names and policy detail (BIPD primary/excess, cargo, trust)
- recent inspections
- recent crashes
- per-docket operating authority

Identity covers her first question. The CSA BASIC scores, inspections and crashes speak to safety. The insurance data names the actual insurers along with policy detail, and operating authority is given docket by docket. Using the plugin requires a FlitIQ Pro or Team subscription.